Managed-agent sessions with no open Office app have no live Excel workbook to drive. For those sessions, the KYC Screener plugin for Claude, which handles know-your-customer screening, includes a way to get a spreadsheet headlessly, meaning that the .xlsx file is written to disk rather than built inside a running workbook. The skill that does this is called `xlsx-author`.